**Troubleshooting: names that no longer import under `anthropic` Python SDK 1.x**

**Symptom.** After a project moves from a 0.x release of the `anthropic` Python SDK to 1.x, imports or attribute references that used to resolve now fail, or a type checker flags them.

**Cause.** The 1.x release removed several names. Most have a direct successor, and the fix is to change the import along with every place the name is used.

**If the name is `BetaBase64PDFBlockParam`:** import `BetaRequestDocumentBlockParam` from `anthropic.types.beta`. The type is identical, so the values that you build need no change.

```python
# 0.x
from anthropic.types.beta import BetaBase64PDFBlockParam
# 1.x
from anthropic.types.beta import BetaRequestDocumentBlockParam
```

**If the name is a transport or proxy type:** take it from `httpx2`, the maintained fork of `httpx` that 1.x uses as its HTTP layer. `anthropic.Transport` becomes `httpx2.BaseTransport`, and `anthropic.ProxiesTypes` becomes `httpx2.Proxy`. The names `AsyncTransport` and `ProxiesDict` in `anthropic._types` were removed too. An async transport is now typed as `httpx2.AsyncBaseTransport`.

**If the name is `READ_MAX_BYTES`:** the constant still lives in `anthropic.lib.tools.agent_toolset`, under the new name `DEFAULT_MAX_FILE_BYTES`.

```python
from anthropic.lib.tools.agent_toolset import DEFAULT_MAX_FILE_BYTES
```

**If the name is `HUMAN_PROMPT` or `AI_PROMPT`:** there is nothing to rename it to. Both `anthropic.HUMAN_PROMPT` and `anthropic.AI_PROMPT` were dropped from 1.x without a successor, so a search-and-replace cannot repair those references the way it repairs the others.